Meeting recaps from a Java-based minutes app sometimes stop before the action items. A teammate refuses to raise the response-length ceiling, arguing that every request would reserve that many tokens from the per-minute output allowance.

The Claude API doesn't work that way. Its output tokens per minute (OTPM) limit applies in real time and counts only the tokens that the model generates. A short recap consumes only the tokens it contains, however high the ceiling is set. Setting a higher `max_tokens` value therefore has no rate limit downside, and the team can give long meetings enough room to finish.

In their Java code the setting is named `maxTokens`, the same spelling that PHP uses. C# and Go call it `MaxTokens`.